**Q: Review Replies for Etsy is only a set of skills with no outside connection, right?**

That's mistaken. Besides its five skills, the Review Replies for Etsy plugin in the Claude marketplace includes a connector named Makebox. The plugin's listing shows Makebox among the included items, with the note "Connects to mcp.makebox.ai". Installing the plugin therefore brings two kinds of components: the Makebox connector, which connects to the host `mcp.makebox.ai`, and the skills that handle review tasks, such as `reply-to-reviews` for drafting public replies and `review-patterns` for summarizing what buyers say.